Terraform import is the step that lets you see and keep the stored settings of an existing Claude Tag channel or workspace (beta API, Claude Enterprise organizations only). Do it before the first apply. Otherwise, that apply clears any omitted `enabled`, `instructions`, `model`, `environment_id`, or `guest_policy`: always for a workspace resource, and for a channel resource when the channel is already set up. The plan gives a warning about the clearing without listing the stored values, and `ignore_changes` doesn't stop it.